Good news arrived for a bike retailer's support team: the first configuration it tested for ticket triage, a newer Claude model tier at low effort, cleared the minimum eval score. The developer now has to choose the next run.

In an eval-driven cost search on the Claude API, each cell pairs a model tier with an effort level, and the minimum score is the quality floor. A pass at tier k and effort e triggers three actions. Record that cell as the incumbent and call its cost c*. Drop the remaining higher-effort cells of tier k. Then step down one tier, and from this point enter only cells projected to cost less than c*.

One check comes first: if the margin over the floor is inside the eval's noise bar, the cell gets a second run before c* moves.